The `build-zoom-contact-center-app` skill in the partner-built Zoom plugin describes a common lifecycle pattern for Zoom Contact Center integrations in seven steps:

1. Initialize platform context early.
2. Build a channel item.
3. Get the service or client instance.
4. Register listeners or delegates.
5. Start the flow.
6. Handle engagement state changes and context switching.
7. End the flow and release resources.